**`tunnel-gateway` and its digest in release 3.0.0**

`tunnel-gateway` was listed as the proxy image in release 3.0.0 of the Claude Enterprise MCP tunnel stack, published December 15, 2026. The setup component ran from this same image. Its version was `v1.0.0`, and its digest was:

```text
sha256:c146ff0fe686494319ef97252d598165e0ae04f75ab0be15b1639bb4db176593
```

On Docker Compose, image digests such as this one identify which release a deployment runs.